A ski-resort snow-report generator runs in two AWS regions, and its developer planned to create one temporary key by hand and share it between both deployments.

That plan fails for Claude in Amazon Bedrock because a short-term bearer token (AWS calls bearer tokens Amazon Bedrock API keys) works only in the AWS region where it was generated. Each deployment needs a token generated in its own region.

Manual creation isn't the only route either. Short-term tokens can be generated in the Amazon Bedrock console or with one of AWS's token generator libraries, which lets each deployment produce its own in code. That matters because a short-term token lasts at most 12 hours, or less if the generating AWS session ends. Long-term tokens can also be generated in the Amazon Bedrock console, but AWS recommends them only for exploration.